**When an appended check never runs**

If a check added to the end of a Claude Code skill fails to show up, Delba de Oliveira's diagnosis is that the skill's description or earlier instructions aren't drawing that check in. The way to find out is to give the skill a fresh task and see whether the added step runs as part of what it produces. This trial is how her July 22, 2026 article recommends verifying an embedded verification loop, meaning a check that fires inside the producing skill.